Which IAM action does a session operation need on Claude Platform on AWS? Starting a session with `POST /v1/sessions` needs `CreateSession`, listing sessions with `GET /v1/sessions` needs `ListSessions`, and removing one with `DELETE /v1/sessions/{id}` needs `DeleteSession`. Archiving depends on the target. For one thread within a session, the action is `UpdateSession`. For the entire session, at `POST /v1/sessions/{id}/archive`, the action is `ArchiveSession`, which authorizes nothing else.